# Porting a project report script from Python to Go, C#, Java or PHP

A Python script that reads Claude Enterprise project reports uses snake_case names throughout. When the same job moves to another Claude SDK, several identifiers are spelled differently. The script in question calls the Usage and Cost Analytics API grouped by claude.ai project (in beta, for Claude Enterprise organizations with access to project tags) and then fetches project names from the Claude Enterprise Analytics API.

**The name join.** Report rows hold only a project ID. The script matches the row's `claude_project_id` to a `project_id` in the response of Get Chat Project Usage or Get Project Usage, then reads `project_name`. After the port:

- Go and C# match `ClaudeProjectID` to `ProjectID` and read `ProjectName`.
- Java matches `claudeProjectId` to `projectId` and reads `projectName`.
- PHP matches `claudeProjectID` to `projectID` and reads `projectName`.

Java and PHP differ only in the ending: Java writes `Id`, and PHP writes `ID`. Whatever the language, keep the branch that handles a missing name, since both endpoints can leave a project unnamed.

**Daily rows.** Python asks for one set of rows per day by setting `time_bucket_width` to `1d`. The parameter becomes `timeBucketWidth` in Java and PHP and `TimeBucketWidth` in C# and Go. Its value stays `1d`.

**Tokens in place of cost.** Sending the same parameters to the usage endpoint returns token usage. Each row then has `usage` where a cost row has `cost`. C# and Go capitalize these as `Usage` and `Cost`, and they also spell the cost row's `amount` as `Amount`.